**We wrapped every endpoint of our CRM as a tool, and now the tool definitions crowd the context before the user says anything. Should we cut the catalog down?**

You don't have to. This is the situation tool search on the Claude API is meant for: many tools are available, yet only a few are relevant to any one request. Rather than placing every schema (a tool's definition) in context upfront, you let Claude search the tool set and load only the schemas that matter for the task at hand. A request to update a contact then brings in the contact-related tools instead of the whole catalog. Loaded definitions are appended rather than swapped, which also preserves the prompt cache.